Which cloud should host a farm-equipment dealer's parts-lookup agent? The team wants the repeated catalog context reused with no configuration, as a colleague saw on Claude Managed Agents, and the company currently builds on Microsoft Foundry.

The feature in question is prompt caching, the reuse of an already processed prompt prefix. In Managed Agents it is always on, has Beta status, covers all models, and is listed for three platforms: the Claude API, Claude Platform on AWS, and Claude Models on Google Cloud (Anthropic managed). For Microsoft Foundry, Amazon Bedrock, Amazon Bedrock (bedrock-runtime), and Claude Models on Google Cloud (Google managed), the only API listed for prompt caching is the Messages API. Staying on Foundry therefore means calling the Messages API and opting in with `cache_control`, at the top level of the request or on content blocks.